Claude for Teachers, Anthropic's offering for U.S. K-12 education, is set up for a school or district by one of its administrators. The administrator gets verified, accepts the K-12 terms and the student data privacy agreement, and connects the organization's email domain and single sign-on. From there, educators and school staff get free access to Claude for Teachers.